`safety_review`, as a `reason_code` on a Claude Platform Access Transparency event, means that Anthropic personnel viewed the content as part of a usage-policy or safety investigation. Its counterpart `incident_response` means that the view took place while Anthropic was investigating an incident affecting your organization. Both codes describe viewing, which separates them from the two codes for preserved content, `policy_violation_investigation` and `csae_report`. Access Transparency delivers its events on the Compliance API Activity Feed.